A federation rule that already exists in an Anthropic organization can be brought under Terraform by its ID. With the Anthropic Terraform provider, the rule is imported into an `anthropic_federation_rule` resource using the `terraform import` command. Here the resource is named `example_federation_rule`, and the quoted placeholder is replaced with the rule's ID:

```shell
terraform import anthropic_federation_rule.example_federation_rule '<federation_rule_id>'
```